`ant beta:organization:federation:issuers` and `ant beta:organization:federation:rules` are the `ant` CLI commands for workload identity federation in the Claude Admin API, and `ant beta:organization:service-accounts` is their counterpart for service accounts. Each one takes `create`, `list` or `archive`. An API key does not authenticate these commands. They need an `org:admin` OAuth token, which the CLI reads from `ANTHROPIC_AUTH_TOKEN`. Tokens from an interactive login are short-lived, so a 401 response means the token should be exported again.

```bash
ant beta:organization:service-accounts list
ant beta:organization:federation:issuers list
ant beta:organization:federation:rules list
```